On Bedrock, per-message `effort` (a beta in which a system message's `output_config` sets effort) has two model lists, one per route. Claude in Amazon Bedrock supports Claude Fable 5.1, Claude Mythos 5.1 and Claude Opus 5.5. The Bedrock InvokeModel API supports Claude Opus 5.6, Sonnet 5.6, Fable 5.2, Mythos 5.2, Fable 5.1 and Opus 5.5, and expects the beta value in the request body's `anthropic_beta` array:

```json
"anthropic_beta": ["mid-conversation-output-config-2026-07-01"]
```